Months after a contract dispute opened, a deputy general counsel asks who confirmed that the matter raised no conflict of interest, and on what date. The attorney who opened it needs to find that quickly.

If the matter came in through the `/matter-intake` skill of the litigation-legal plugin in Anthropic's claude-for-legal repository, the answer sits in the `conflicts` block of its `_log.yaml` row. The block holds `status`, `method`, `cleared_by`, `cleared_date` and an `override` sub-block with `by`, `date` and `rationale`. With sample data it looks like this:

```yaml
  conflicts:
    status: cleared
    method: corporate-legal
    cleared_by: "K. Patel"
    cleared_date: 2026-04-20
    override:                   # populated only on Path 3 bypass
      by: null
      date: null
      rationale: null
```

The `cleared_by` and `cleared_date` fields answer the question. The `override` fields are filled only on what the skill calls a Path 3 bypass, and they are null in this sample.